Three quoting units exist for savings ceilings (each lever's maximum saving) in a Claude API cost report, and the available data selects one. Usage and cost reports permit a dollar range labeled `measured`. App-side `usage` logs, or just a bill total reported by the user, permit a percentage of the current bill. A pure code read with neither permits relative buckets ("largest / medium / small") or an order-of-magnitude band, and no specific figures.